An insurance quoting tool is being moved onto Claude Models on Google Cloud (Anthropic managed), and its developer wants to replay yesterday's customer conversations the moment the new workspace is saved, reasoning that the company's bucket is already selected.

That replay should wait. With Enterprise Frontier Safeguards (EFS), which is in beta, choosing a bucket and saving does not move storage instantly. The selection needs time to take effect, and before it does, Sealed Safety Data might be written to Anthropic-managed storage instead of the company's Cloud Storage bucket.

For this early period the workspace should get test requests and nothing else, and those requests must hold no sensitive data. The developer can write a few invented quotes, such as a fictional driver asking about a fictional car, send those with the new workspace's ID, and watch for objects in the bucket.